# Questions and answers: relaying agent output and user input with the TypeScript Agent SDK

**My application passes a second agent's report into a session. Should the message's `origin` be `peer`?**
No. In `SDKMessageOrigin`, the type behind the `origin` field of `SDKUserMessage`, `kind: "peer"` marks messages from another Claude Code agent: an in-process teammate, a subagent, or a cross-session peer, which is another of your Claude Code sessions. The desktop app declares it when relaying messages between sessions. An application relaying agent output uses `isSynthetic` and `client_composed`.

**What do I set, exactly?**
Give the text its own message, leave `origin` unset, and set these two values. The same applies to any text the user didn't write, such as a fetched page.

```typescript
const relayFields = { isSynthetic: true, client_composed: true };
```

**Why is `client_composed` needed?**
With `client_composed` set to `true`, text that starts with `/` doesn't run as a command.

**Which kind describes such a message?**
`unclassified` covers messages marked as not coming from the user, and an `SDKUserMessage` sent with `isSynthetic: true` is an example. The kind requires Claude Code v2.1.223 or later.

**A user typed `ultracode` in my interface and the keyword wasn't accepted. What should I check?**
Look at the `origin` of the forwarded message. The `ultracode` workflow keyword is a check that requires a human-typed prompt, and such checks don't accept a message that lacks the human origin, even though Claude still reads it as the user's. Forward typed input with this value:

```typescript
const typedFields = { origin: { kind: "human" } };
```